**I have browser use working through the Messages API and plan to move that agent to Claude Managed Agents next sprint. Will the tool carry over?**

It won't at present. The browser use tool, the `browser_toolset_20260801` toolset that lets Claude navigate, read, and interact with webpages, is not currently available in Claude Managed Agents.

The route you already have is the documented one. You declare the toolset in the `tools` array of a Messages API request, your application runs each browser action against its own browser automation, and it returns the results to Claude. If the agent depends on browser use, keep that part on the Messages API.